**How newly added Plugins get an installation setting**

When a Plugin joins an organization's marketplace and has no installation setting of its own, it receives the marketplace's default, if one has been set, as its organization-wide setting. Plugins already in the marketplace with no individual setting are treated the same way. A Claude Enterprise organization sets that default with the Claude API call `POST /v1/organizations/plugin_marketplaces/{marketplace_id}`, known as Update Plugin Marketplace. The call belongs to the Plugins API, which Claude Platform (Claude Console) organizations and HIPAA-readiness-enabled organizations do not have.